Two engineers at a wedding-venue booking marketplace disagree about where Claude spending figures should come from. Ife wants dollars next to token counts. Marco wants dollars next to the number of staff who actually use Claude. Each has found an API that reports cost, and each thinks the other picked the wrong one.

Both are right, because cost data is available from two Anthropic APIs:

- The Usage and Cost Analytics API reports costs alongside token usage, for Claude Console and Claude Enterprise organizations. This is Ife's view.
- The Claude Enterprise Analytics API reports cost data alongside engagement and adoption data, for Claude Enterprise organizations. This is Marco's view.

Their company is on Claude Enterprise, so one Analytics API key (scope `read:analytics`, created in claude.ai by the primary owner) works with both. Marco should note that his API returns amounts as decimal strings in cents: `"41280.000000"` is $412.80 USD.